**Briefing: the new Organization settings menu in Claude**

Anthropic's Claude changelog carried an entry dated Dec 10, 2026, titled "Organization settings has a new menu". It applies to the Claude product and lists two account types, Team and Enterprise. On that date the menu was described as rolling out on those two plans.

**What the layout looks like.** The Organization settings menu now groups its pages into collapsible sections, meaning groups that can be folded away or opened. Two tools sit at the top of the page: search and a notifications bell.

**One condition on notifications.** The announcement makes an exception for some Enterprise customers. Enterprise organizations with Home keep using Home for notifications. An administrator on an Enterprise plan therefore needs to know whether the organization has Home before telling colleagues where notifications are found.

**What is left alone.** Anthropic presents the update as a change to the menu and states, "Your settings, permissions, and links stay the same." By that account, settings an organization has already chosen carry over, permissions are unchanged, and existing links are unaffected.

**Summary for an internal notice.** Team and Enterprise organizations were getting a reorganized Organization settings menu as of Dec 10, 2026, with collapsible sections, search and a notifications bell. According to Anthropic, the organization's settings, permissions and links do not change with it.